**Timeline: How Datadog's Bottleneck Moved, and Where Temper Points**

Datadog reached Temper, its kernel for verifying and deploying agent-written specifications, through three earlier projects.

- **2024: Courier.** Datadog introduced this distributed queuing system, which took one year to build by hand.
- **September 2025: BitsEvolve.** This closed-loop evolutionary optimization harness was limited by its feedback loop.
- **Next: Helix.** Claude Code did most of the construction of this Kafka-comparable streaming service, with one human steering, but humans still had to coordinate to ship work to production.
- **Then: Temper**, which serves Datadog's dark factory for Helix. "Dark factory" is a term popularized by Simon Willison for a software process where agents carry on working without humans on the virtual factory floor.

The Datadog team now advises treating verification, not generation, as the real constraint. Its reasoning is that agents already outpace any team's ability to review, and that failure modes collect between what is generated and what is proven. Investment should go there instead of into additional throughput.

Temper rests on the idea that each artifact should be small enough to fit in a person's head. According to Anthropic's July 21, 2026 article on Temper, high-assurance software such as aviation and financial systems has been built this way for decades. Until agents arrived, reaching that rigor with humans was too costly for general software.

Looking ahead, Sesh Nalla, Datadog's VP of engineering, said: "If agents can build software autonomously inside factories with this kind of discipline, maybe we don't need to stop at dark factories. Software built this way starts to feel like an organism we can grow, cultivate, and evolve through feedback, selection, and adaptation."